On docs.rs, the reference for the Anthropic Rust SDK (https://docs.rs/anthropic) names Cargo features beyond these ten: `admin`, `schemars`, `bedrock`, `aws`, `vertex`, `google-cloud`, `foundry`, `opentelemetry-0_33`, `test-util` and `native-tls`. A Cargo feature is an optional part of a crate. Whichever one you pick for this beta SDK, you turn it on with `cargo add anthropic --features <feature>`.